"Not checked" is the entry Claude gives for a designed binder's immunogenicity when no suitable predictor is available. The alternative requires a tool that predicts peptide binding to HLA class II, with MixMHC2pred, IEDB consensus and NetMHCIIpan named as examples; it must be installed and, where a licence is required, licensed. In that case 15-residue peptides are scanned against a reference DRB1 panel. This rule, which covers only what can be computed, comes from the developability checks of the Binder Gauntlet skill in anthropics/life-sciences.